**Does a one-hour cache depend on the provider?**

It does not. A Claude app gets the 1-hour duration, like the 5-minute one, at general availability on Microsoft Foundry, Vertex AI, Amazon Bedrock, Claude Platform on AWS and the Claude API; both belong to prompt caching. Two other features have equal reach at beta status: context editing and compaction. The exception concerns Bedrock, where neither Claude Mythos 5.2 nor Claude Fable 5.2 is listed for the keep-tail, background or on-demand kinds of compaction.